The sample 1099 prep list in the tax-season-organizer skill's year-end example (Anthropic's Small Business plugin) is headed "1099 prep list — 2024" and labeled "For review by your accountant · Not tax advice." It has five parts: a summary with counts, a table of 1099-NEC candidates, an action list of contractors missing an IRS Form W-9, a payment processor note about PayPal, and a checklist of next steps for the accountant. The candidates table has columns for payee, total paid, sources, W-9 status and notes.